**User Management** set to **Can manage** is an extra requirement for a Claude Tag admin who adds a channel manager on the Enterprise plan. It's needed on the admin's role in order to move the new manager to the **Custom roles** access level, the only level on which the manager role works. Without it, the member is still added but shows **Not in effect** until their access level is changed on the Members page. A Claude Tag admin is a member whose custom role includes the **Claude Tag Admin** permission.